**Where does an inbound file end up if it never becomes its own matter?**

It stays in `inbound/`. The litigation-legal plugin in Anthropic's anthropics/claude-for-legal repository describes two such cases for incoming legal correspondence. When the item relates to an existing tracked matter, it is linked through the `related_matters` field in `_log.yaml`, the matter log, while the file itself remains in `inbound/`. When the item is handled and closed with no matter needed, it also remains in `inbound/`, where it serves as a record. Only a third case, an item that should become a matter, leads to creating a new matter.